Hana maintains a hospital scheduling app with four other developers. She has written guidance for Claude Code on how their API routes are named, the steps for adding a database migration, and which folder holds which service. None of it would make sense in another codebase, and she wonders whether it needs packaging for installation.

Packaging isn't needed here. In Claude Code, such guidance belongs in skills committed to the repository under `.claude/skills`, where everyone who clones the repo gets them automatically. This method works well for three kinds of content: team coding standards, project-specific workflows, and skills that reference the codebase's structure. Hana's naming rules, migration steps and folder map match those three in order. Plugins, the installable route through a marketplace, are best for skills that aren't too project-specific.